Budget forecasts for a language-learning app's lesson-planning agent keep coming in low. The developer measures each request before sending it, but the stronger model that the agent consults never shows up in the number.

That gap is expected. For a request that includes the advisor tool (Claude API beta, header `advisor-tool-2026-03-01`), token counting returns only the input tokens of the executor's first iteration. The executor is the model doing the task, and the advisor is the higher-intelligence model it consults. The advisor's own tokens are left out.

To approximate the advisor side, count the same messages again with `model` set to the advisor model. In Python:

```python
client.beta.messages.count_tokens(
    model="claude-opus-5-6",
    messages=messages,
)
```

Treat the result as a rough estimate. After real requests run, the `usage.iterations` array gives the per-iteration breakdown, and entries with `type: "advisor_message"` are billed at the advisor model's rates.